After creating a path from Anthropic into his company's private network, a backend developer at a furniture retailer tries sending traffic to an internal MCP server. It is refused, and he wonders whether he got the address wrong or missed a step.

Two rules of the `anthropic_beta_tunnel` resource in the Anthropic Terraform provider cover both possibilities. That resource manages an MCP tunnel, which lets Anthropic reach MCP servers inside a private network.

The first rule concerns addressing. Each tunnel has a `domain` attribute, and an MCP server URL goes through the tunnel when its host is a subdomain of that `domain`. The second rule concerns readiness: a tunnel refuses MCP traffic until it has a certificate, which is a separate resource named `anthropic_beta_tunnel_certificate`. The developer should confirm that his URL's host is a subdomain of `domain`, then add a certificate if the tunnel has none.